**Hand-built thread requests that stay paused**

A fitness-coaching app relies on the Claude SDK to continue long training plans by itself, and most code paths finish cleanly. One path builds its requests by hand, setting `thread` directly, and those plans stay paused.

The app uses Resumable Messages (beta, header `resumption-2026-10-08`) with the SDK's automatic resuming. Under automatic resuming, the tool runner and the thread helper resume a turn for the developer. It doesn't apply in three cases:

- token counting
- the Message Batches API
- requests that set `thread` (`Thread` in C# and Go) without the thread helper

The stuck path is the third case. The developer can move it onto the thread helper, or resume it manually with a continue request that carries empty `messages` and the resumption token.